**How to check Claude Opus 4.8 code before running it on Claude Opus 5**

One combination of settings makes a request to Anthropic's Claude Opus 5 fail, and it breaks code written for Claude Opus 4.8. These steps find it.

1. **Note the effort level of each request.** Effort is the main control for Claude Opus 5. The model supports the full ladder of five levels, in ascending order: `low`, `medium`, `high`, `xhigh` and `max`.

2. **Search the code for requests that disable thinking.** Thinking is the model's reasoning before its answer, and on Opus 5 it is on by default. The setting that turns it off looks like this:

   ```
   thinking: {"type": "disabled"}
   ```

3. **Compare the two settings.** Opus 5 lets thinking be turned off only up to effort `high`.

   | Effort | Disabling thinking on Opus 5 |
   |---|---|
   | `low`, `medium`, `high` | allowed |
   | `xhigh`, `max` | fails with a 400 error |

4. **Fix each conflict.** A request that pairs disabled thinking with `xhigh` or `max` needs one change. Either remove the setting, which leaves thinking at its default of on, or lower the effort to `high` or below.

5. **Run the updated code on a platform that offers the model.** Opus 5 is available on Claude in Microsoft Foundry, Claude on Google Cloud, Claude in Amazon Bedrock, Claude Platform on AWS and the Claude API.